**Agents for audits, content plans and market opportunities**

Scored audit reports, full content plans and the identification of market opportunities are each handled by a separate autonomous agent in one Claude Code plugin for search engine optimization (SEO). The audit reports come from the SEO Auditor, the content plans from the Content Strategist and the market opportunities from the Competitor Analyzer. These three agents belong to SearchFit SEO, as described on its page in the Claude plugin marketplace.